Content can move from Jira to Confluence and back again because the two products describe documents with shared node types. A Jira description built from `doc`, `paragraph`, `heading`, `bulletList`, `codeBlock`, `table` or `panel` nodes uses the vocabulary that a Confluence ADF body does. On the Confluence side, Anthropic's confluence-api skill in claude-tag-plugins identifies the body format that carries ADF as `atlas_doc_format`.